A changelog generator claims that a release removed a configuration flag. The developer's review step asks another agent to "double-check this" and gets a verdict with no evidence attached.

For verifier subagents, Anthropic's orchestration mode example on the Claude API (Python, `claude-opus-5-6`) uses wording tilted against the result:

```python
"Adversarially verify the subagent result below: try to REFUTE it. Re-derive the "
"claims yourself with bash rather than trusting the result, and look for evidence "
"that contradicts them. Default to refuted if uncertain. Call report_findings with "
"summary 'refuted: <why>' or 'confirmed: <why>', citing the file:line or command "
"output that decided it.\n\n"
```

`verify_prompt_for(subtask, result)` appends the subtask and the result to this text. Doubt counts as refutation, and the verdict arrives through the `report_findings` tool with a cited file:line or command output. The example's bash tool runs model-written commands on the local machine without a sandbox, so add sandboxing beyond local experimentation.